An HTTP server is a Model Context Protocol (MCP) server type that a Claude Code plugin configures with `"type": "http"`, a `url` and `headers`. The headers can carry a bearer token and custom values. The plugin-dev mcp-integration skill lists its use cases as REST API-based MCP servers, token-based authentication, custom API backends and stateless interactions.

```json
{
  "api-service": {
    "type": "http",
    "url": "https://api.example.com/mcp",
    "headers": {
      "Authorization": "Bearer ${API_TOKEN}",
      "X-Custom-Header": "value"
    }
  }
}
```